Personal connectors are the connectors on a member's own claude.ai account, and Claude Tag can use them in Slack for that member's own requests. Claude uses them only after the member allows it. They are separate from the Claude Tag connectors that an Owner or a Claude Tag admin configures for all of Slack, one workspace, or one channel. Claude Tag is available to organizations on Team and Enterprise plans, on Anthropic's first-party service.